An illustrator is about to sell her first brush pack. She needs a page for people to land on, something to sell, an announcement email and a short run of follow-up messages, and she would like to know how much of it can be set up from Claude.

The Kit MCP in the Claude marketplace connects Claude to her account on Kit, an email marketing service for creators. Its creation tools are:

```
create_broadcast
create_custom_field
create_landing_page
create_product
create_sequence
create_sequence_email
create_snippet
create_subscriber
create_tag
create_webhook
```

Her launch maps onto several of them: `create_landing_page` for the page, `create_product` for the brush pack, `create_broadcast` for the announcement, and `create_sequence` with `create_sequence_email` for the follow-ups.